**Q: As far as I remember, the C# SDK can't touch our organization's IP allowlist or connectors. Is that still true?**

That was fixed on 2026-12-09, when version 13.19.0 of the Anthropic C# SDK shipped. It added support for reading the IP allowlist and for replacing it. The Admin API coverage also grew by three resources in that release: Connectors, Connector Requests and Connector Request Blocks.

One more set of additions landed alongside these: endpoints for Claude Tag Bundle repositories and for Claude Tag Bundle plugins. If you can't find any of these in your code, check that your `Anthropic` package is at 13.19.0 or newer.